While planning a family reunion, Helen asks Claude on her iPhone, "What's my cousin Dana's phone number?" and gets no lookup. Nothing is broken. The Claude iOS app connects to Messages, Mail, Calendar, Maps, Reminders and Location Services, but Claude does not have direct access to the user's contacts, so it can't pull Dana's number from Helen's address book.

Claude can still help with the invitation itself. Helen asks it to draft a text to Dana with the date, time and place of the reunion, and Claude shows a preview card in the conversation. Tapping the card opens Messages with the wording pre-filled, where Helen reviews it and sends it to Dana as she normally would. Message drafting is supported on all Claude plans and requires no permission.